Someone browsing the Claude plugin marketplace for a way to link an agent with Dataiku will find an entry credited "Made by Dataiku" and marked "Anthropic verified". The maker of the plugin is therefore Dataiku itself, while the verification label bears Anthropic's name. That entry is called Dataiku Headless.